The error handler of an orchard's harvest-planning tool reads `error["details"]["error_code"]` from every failed Claude API response and crashes with a `KeyError` on a plain 404.

Only some Claude API errors include `error.details.error_code`. The `type` is always present and may cover several causes; a code, when present, singles out one of them. For example, `enforced_spend_limit_reached` narrows a `rate_limit_error` on the Messages API. The full list appears under `ErrorDetails` in the API reference, and it can grow. A handler should treat the code as optional and fall back to `type` or the HTTP status when it is missing or unfamiliar.

```python
err = body["error"]  # body is the parsed JSON error response
code = err.get("details", {}).get("error_code")
if code == "enforced_spend_limit_reached":
    cause = "spend cap"
else:
    cause = err["type"]
```